A business reporter covering investment firms hears that one of the large ones is building an AI system for its risk team. Before filing, she needs to know who is involved, what the system is, and when it became public.

The firm is Millennium, and its partner is Anthropic, the company that makes Claude. Anthropic announced the work on August 6, 2026, in an article titled "Millennium and Anthropic are building a digital risk analyst with Claude." Her copy should get two points right. First, the project is a co-development: Anthropic said it was working with Millennium to develop the digital risk analyst together, and the article described it as being built at that date. Second, the description of Millennium as "one of the world's largest alternative investment management firms" is Anthropic's own wording, so she should attribute it to Anthropic.